`vouch-run` executes a pipeline in Vouch, a plugin in the Claude plugin marketplace. It runs the pipeline's stages sequentially and debits the budget for each stage. The work itself goes to the `vouch-stage` subagent, which `vouch-run` spawns. As an optional step, it calls `vouch-adversary`, the plugin's claim verifier, on any Claim objects.